**`start.sh` in sentry-autofix**

`start.sh` launches the guided setup of the sentry-autofix quickstart in anthropics/claude-quickstarts:

```bash
cd managed-agents/sentry-autofix
./start.sh
```

The script installs or updates Sentry's Agent Plugin for Claude Code at project scope, which `.claude/settings.json` records, and then starts Claude with the walkthrough in `CLAUDE.md`. The plugin gives the setup conversation an authenticated Sentry MCP connection. With it, Claude lists your organizations and projects for you to choose from, and later finds the demo issue's short ID.